A cleanup job at a résumé-polishing site deletes all logs after three days to keep storage tidy. Then a user's complaint arrives about activity from two weeks earlier, and nothing is left to inspect.

The site calls Claude through Claude Models on Google Cloud (Google managed), where prompts and completions are logged with Agent Platform's request-response logging service. Anthropic's recommendation is to keep at least the last 30 days of those logs. Two reasons stand behind it: the logs help you understand your activity, and they help you investigate possible misuse.

For this site, that means changing the cleanup job so it spares the most recent 30 days or more. Turning on the logging service doesn't give Google or Anthropic any access to your content.